To save disk space, Oleg planned to mount a single shared volume into all five worker containers on his build server. The workers are runners for a Claude Code self-hosted environment, which executes Claude Code cloud sessions inside his company's network and is in public beta for Team and Enterprise plans.

That layout is the wrong one. Runners that use the same `--base-dir` on one filesystem share the repositories cloned there. The correct arrangement for several runners on one host has three parts:

1. Each runner gets its own container.
2. Every runner is given the same `--base-dir` path.
3. Behind that path is storage that no other runner's container mounts.

The path string is identical everywhere while the storage is separate, so each runner ends up with its own working directory. Oleg needs separate storage for each of the five containers.